`claude-opus-4-8`, `claude-opus-4-7`, `claude-opus-4-6` and `claude-opus-4-5-20251101` are the 4-series Opus models that support Messages API streaming, which returns a Claude response incrementally. Two more 4-series models support it as well: `claude-sonnet-4-6` and `claude-haiku-4-5-20251001`. That makes six supported 4-series model IDs, and two of them, the Opus 4.5 and Haiku 4.5 entries, end in a date suffix.